**GitLab URLs in Claude Code plugin marketplaces**

GitLab support for plugin marketplaces arrived in Claude Code 2.1.232 on August 13, 2026. A bare `gitlab.com` repository URL began cloning the same way a `github.com` URL does, and this includes repositories inside nested subgroups. The release also changed the hints shown when a clone fails to authenticate, so that they name the actual git host.